**Q: Minimum Claude Code version for loading skills from an MCP server?**

There are two minimums, and the one that applies depends on where the server comes from:

- **A connector added on claude.ai:** Claude Code v2.1.347 or later.
- **Any other MCP server**, such as one you add directly with `claude mcp add`: Claude Code v2.1.331 or later.

A version such as v2.1.340 is therefore new enough for a directly added server but too old for skills from a claude.ai connector. The version number isn't the only condition, because skills served over the MCP Skills extension load only in supported Claude Code setups. A setup that can't load skills can still get the server's tool list.